**`_server.md` in Claude Code plugin eval mocks**

`_server.md` is an optional file in a `mocks/<server>/` directory used by `claude plugin eval` (Claude Code v2.1.269 or later). It is one `type: agent` mock, meaning the judge model acts as the MCP server, and it answers all the tools named in its `tools:` frontmatter key. If a `<tool>.md` file exists for one of those tools, that file wins. An `expect:` input guard in `_server.md` causes a load error unless `tools:` lists only one tool, so guards belong in the individual `<tool>.md`.

```markdown
---
type: agent
tools: [create_issue, list_issues]
---
Act as an issue tracker that starts empty.
```